A Python example showed a telematics vendor how to blank a backup model's speed with `None`, but the vendor's driver-coaching services are written in Go, Java, Rust, C# and PHP. Each team needs its own equivalent.

The goal is a null `speed` on a fallback entry, the item naming a model that takes over when Claude refuses a request. Each Claude API SDK has its own form:

- Go: `ExtraFields: map[string]any{"speed": nil}`
- Java: `.speed(Optional.empty())`
- Rust: `Nullable::Null`
- C#: `new BetaFallbackParam(model) { Speed = null }`
- PHP: `BetaFallbackParam::with(model: $model)->withSpeed(null)`

Null is the value to use on every client-side fallback entry, where leaving `speed` out of a fast mode request's entry retries at `"fast"`. In server-side fallback, null yields standard speed under the `server-side-fallback-2026-07-01` beta, and `server-side-fallback-2026-06-01` treats it as unset.